**Hey, two odd things with plugin installs lately: one failed over a submodule, and another finished with a warning where I expected a success message. Related to an update?**

Both match changes in Claude Code 2.1.323. Marketplace and plugin installs now fail when a git submodule isn't on the commit its repository records, which explains the first one. The second comes from how results are reported: when a plugin's install command writes to stderr, `claude plugin install` and `/plugin` show a warning instead of success. So a submodule mismatch fails the install, while stderr output from the install command changes the message to a warning.